**Troubleshooting: null or missing fields in Get Skill Usage rows**

These entries cover the beta Claude Enterprise endpoint `GET /v1/organizations/analytics/skills`.

**A member's skill has a null `skill_display_name`.** This is expected. The field holds a readable name for rows whose `skill_name` is an opaque id, but analytics-key holders are not shown the names of private or personal-plugin skills. A name appears only if the owner used that skill from Claude Code or Cowork within the period you requested, and it is the name that client reported then.

**A skill that is not personal has a null display name.** Check whether `skill_name` is already readable, since no display name is supplied in that case. Other causes are an Anthropic-provided plugin skill (these are not resolved), an organization skill or plugin whose name can no longer be found, such as a deleted one, and display-name resolution not being enabled for the organization.

**`rbac_group_id` is absent.** Add `group_by[]=rbac_group_id`; the tagged `rbac_group_...` value, which matches the spend-limits API spelling, is returned only for requests grouped that way.

**`rbac_group_name` is null.** The group was deleted or its name could not be resolved. `rbac_group_id` remains the stable key.

**`chat_cowork_unified_metrics` is absent.** The field is omitted where Chat and Cowork unified (Cowork's features inside claude.ai chat) is not available. Where present, it records skill use while members had that mode turned on, with a `chat` part for chat conversations and a `sessions` part for Cowork sessions.

**A count inside that object is null.** In date-range mode (`starting_date`/`ending_date`), a count is null where it cannot be computed.